**Pointing at a Drive or Box file from the chat box**

Noah, a marketing manager, keeps describing file names and folders so that Claude can track down his campaign briefs. He would like to pick the file while typing.

In Claude Desktop on 3P (third-party), `mcpFileMentionsEnabled` ("Let members add files with @") enables this. It is a boolean available since version 20.12914.0 and stays off unless set to `true`.

```json
{
  "mcpFileMentionsEnabled": true
}
```

Typing @ in a chat then lists files from the member's own Google Drive and Box, provided `managedMcpServers` has those services at Google's or Box's address. Google Drive also counts when it sits behind the organization's gateway or on a server of that name. Noah should know that whatever he types after @ goes to those services before he sends the message.